**`SDKMessage` in the TypeScript Agent SDK**

`SDKMessage` is the union type in `@anthropic-ai/claude-agent-sdk` that covers every message a query can return. Core members include `SDKAssistantMessage`, `SDKUserMessage`, `SDKResultMessage`, `SDKSystemMessage`, `SDKPartialAssistantMessage` and `SDKCompactBoundaryMessage`. The union also holds the hook messages `SDKHookStartedMessage`, `SDKHookProgressMessage` and `SDKHookResponseMessage`, the task messages `SDKTaskStartedMessage`, `SDKTaskProgressMessage`, `SDKTaskUpdatedMessage` and `SDKTaskNotificationMessage`, and others such as `SDKRateLimitEvent`, `SDKAPIRetryMessage` and `SDKPermissionDeniedMessage`.

```typescript
import { query } from "@anthropic-ai/claude-agent-sdk";

for await (const message of query({ prompt: "Hello" })) {
  console.log(message); // one member of the SDKMessage union
}
```